An orchard cooperative's harvest-planning agent passes frost questions to a weather helper. During a post-season review, the developer wants to know which edition of the helper was wired in, and at what moments that link could have moved.

In Claude Managed Agents (beta, header `managed-agents-2026-04-01`), agents are versioned configurations, and one agent names another through a `predefined_agents` list under `subagents` or `workflows` in its `multiagent` block. Each entry there points to a single fixed version of the listed agent. Two events set that version: creating the listing agent, and any later update to the listing agent that includes that list.

For the harvest planner, the developer should look at its creation and at each update that carried the list. An update that changed only `system` left the reference as it was, and so did every edit to the weather helper itself.